**Which Claude models accept the effort parameter through the Messages API on Amazon Bedrock?**

Eleven models do. The effort parameter, which trades response thoroughness against token use, is available in the Messages API on Amazon Bedrock for:

- Claude Fable 5.1 and Claude Fable 5
- Claude Mythos 5.1 and Claude Mythos 5
- Claude Opus 5.5, Claude Opus 5, Claude Opus 4.8 and Claude Opus 4.7
- Claude Sonnet 5.5 and Claude Sonnet 5
- Claude Haiku 5.5

Set it with `output_config.effort` on the request; if you omit it, the model's default level applies. Amazon Bedrock (bedrock-runtime) is listed as a separate platform with its own set of models, so check which of the two you are calling.